A game studio keeps a large vendor folder inside the repository where its agent works. Mateo, who hosts the agent, wants that folder handled as though it were not part of the project directory, without moving it somewhere else on disk.

Version 0.3.329 of the Claude Agent SDK for TypeScript added `permissions.workingDirectoriesExclude` to the `Settings` type. It holds paths that the working-directory read and write blocks treat as outside the working directory. Listing the vendor folder there gives Mateo the behavior that he wants from those blocks.

The setting is read from only two places: `--settings` and settings that the host sends. An entry anywhere else is not read, so Mateo has his host app send the path in its settings.